A structural-engineering review assistant offers a standard mode and a "deep analysis" mode that raises the effort level of Claude Opus 5.6 (`claude-opus-5-6`). Its developer needs an output limit for the request that condenses lengthy reviews in each mode.

The request uses on-demand compaction, a Claude API beta switched on with the `compact-2026-09-04` header and `compaction={"type": "summarize"}`. Claude Opus 5.6 writes long summaries, and a compaction call that runs into `max_tokens` returns none, so the limit needs headroom. The recommended floor on this model is 16,000 tokens. When the effort level is `xhigh` or `max`, the floor rises to 64,000 tokens, and the response should be streamed.

A single value of 16,000 is therefore too low if deep analysis runs at `xhigh` or `max`. The assistant can choose the limit by effort level and turn on streaming for those two levels.